A 400 error is what Claude Sonnet 5.5 returns when a request asks it to skip up-front thinking while effort, the token-spending level in `output_config.effort`, is `xhigh` or `max`. Those two levels call for adaptive thinking, which is the model's default. Skipping the initial thinking works at `high`, `medium` and `low`. The thinking type that requests it on Claude Sonnet 5.5 is `"between_tools"` rather than `"disabled"`, sent in the Messages API as `thinking: {"type": "between_tools"}`.